Libraries and integrations are Anthropic's packages and compatibility layers that expose Claude through another framework's API surface. They are not general-purpose Messages API clients. One is Apple Foundation Models, a Swift package for Apple's `LanguageModelSession` API. Another is OpenAI SDK compatibility, which lets a developer use Claude through the OpenAI SDK surface.